Two signals reveal that records may be missing from a Claude Data dashboard or Claude Motion film exported by the Compliance API's Download Code Artifact Content endpoint. The final line, whose `type` is `end`, has `whole` set to `false`, and the data file's name becomes `files/_data.partial.jsonl`. The content itself is carried by lines of `type` `record`, each a JSON object with `collection`, `key` and `data`. The file's usual name in the ZIP archive is `files/_data.jsonl`.